Separate questions on plot, character and style can all refer to one long text that is cached for a whole batch. With the Claude Message Batches API in Python, the text goes into a system block marked with `"cache_control": {"type": "ephemeral"}`, placed after a brief role instruction. That list of blocks is created a single time and handed to the `system` parameter of each request's `MessageCreateParamsNonStreaming`.

```python
shared_system = [
    {"type": "text", "text": "You are a literary analyst."},
    {"type": "text", "text": large_document_text, "cache_control": {"type": "ephemeral"}}
]

request = Request(
    custom_id="analysis-0",
    params=MessageCreateParamsNonStreaming(
        model="claude-opus-5-6",
        max_tokens=16000,
        system=shared_system,
        messages=[{"role": "user", "content": "What drives the plot?"}]
    )
)
```